**Claude Code 2.1.2 on Windows: managed settings path and winget**

Claude Code 2.1.2 deprecated the Windows managed settings path and told administrators to migrate to a new one.

Deprecated:
```
C:\ProgramData\ClaudeCode\managed-settings.json
```

Migration target:
```
C:\Program Files\ClaudeCode\managed-settings.json
```

That release also added support for installations made with Windows Package Manager (winget), including automatic detection of such installations and update instructions.